**Will a Claude Tag settings audit tell me who flipped a setting, or whether channels drifted from the config we keep in our repo?**

Those are two separate jobs, and each has a better tool than an audit. An audit through the Claude Tag API (beta, for Claude Enterprise organizations) shows which settings apply in a Slack channel, the level each one comes from, and where Bundles of access are attached.

For the "who changed it" question, turn to Claude Tag Activity Feed events. For comparing channels with configuration that your team maintains, sync the settings from version control. Keep the audit for cases such as explaining Claude's behavior in one channel or reporting on how every channel is configured.